**Am I right that the RocketReach plugin for Claude has five parts?**

Yes. The RocketReach plugin for Claude Code and Cowork includes five components: build-list, enrich-company, enrich-person, prospect and verify-email. With build-list you filter people or companies into an exportable table. Two components handle lookups: enrich-company returns a company profile, and enrich-person returns a person's profile with verified contact info. The prospect component turns a plain-English description of your ideal customer into a ranked table of decision-makers. Finally, verify-email checks whether an email address that you already have is deliverable.